**Q: I've got an Admin API key with `read:connectors`. If I pass a sister org's ID as `organization_id` when listing Connector Request Blocks, shouldn't that work? I get a 404.**

That 404 is expected. On `GET /v1/organizations/connector_request_blocks` in Claude's beta Connectors API (Claude Enterprise only), reading a different organization is reserved for `read:compliance_org_data` or `read:org_audit` keys created for all of a parent organization's linked organizations. Any other key, including your `read:connectors` key, may pass only its own organization's ID as `organization_id`, and another organization's ID returns 404.

There's a related rule at the other end: a key that has no organization of its own must always pass `organization_id`.